**A block's `citations` list belongs to every line its text touches**

`citations` on a `text` block in a Claude API response supports that block's text, which in a "field: value" extraction can be a bare value or a full line. A parser therefore joins text in order, starts a new line at each newline character, and copies the list onto each line containing part of the block. In this Python code, `content` is the response's JSON `content` array:

```python
lines = [{"text": "", "citations": []}]
for block in content:
    if block["type"] != "text":
        continue
    for i, part in enumerate(block["text"].split("\n")):
        if i > 0:
            lines.append({"text": "", "citations": []})
        lines[-1]["text"] += part
        if part:
            lines[-1]["citations"] += block.get("citations") or []
```